The `none` subcommand of the matter-workspace skill, in the regulatory-legal plugin of anthropics/claude-for-legal, detaches the user from any active matter so that work proceeds at practice level only. It tells Claude to set `Active matter:` in the practice-level CLAUDE.md, the file holding the practice profile, to `none — practice-level context only`, and to confirm with the user.

```
/regulatory-legal:matter-workspace none
```